`tracing_subscriber::fmt::init()` is an example of the subscriber that the Anthropic Rust SDK (beta) needs before you can see its logs. The SDK logs through the `tracing` crate, and the subscriber is one of two requirements. Add it to your program:

```rust
tracing_subscriber::fmt::init();
```

The other requirement is an environment variable: run the program with `RUST_LOG=anthropic=debug`. With both in place, the logs show each request sent to the Claude API and each response.